**Q: Fonts and colors are sorted. What other levers does Anthropic's frontend prompt pull so that Claude Opus 4.5 sites don't all feel stamped from one template?**

Three more are worth copying from Anthropic's sample `<frontend_aesthetics>` system prompt. The first is the page background, where it wants atmosphere and depth in place of a default solid color:

```text
- Backgrounds: Create atmosphere and depth rather than defaulting to solid colors. Layer
CSS gradients, use geometric patterns, or add contextual effects that match the overall
aesthetic.
```

The second is structure. Its avoid list includes predictable layouts and component patterns, along with cookie-cutter design that lacks context-specific character. The third is variety: Claude is told to move between light and dark themes, different fonts and different aesthetics.